**Checking before I install: the LunarCrush plugin for Claude delivers sentiment and market data in real time, not only raw social numbers, correct?**

Yes, that matches how the plugin is described. The LunarCrush listing in the Claude marketplace says the plugin streams real-time data directly into AI workflows, and it names four kinds: social metrics, sentiment analysis, trending topics, and market data. Social metrics are therefore one item in a set that also includes the sentiment analysis and market data you asked about, along with trending topics. The listing's own wording is: "Stream real-time social metrics, sentiment analysis, trending topics, and market data directly into your AI workflows."